**Signs that a workflow should call its tools from code**

Does the task repeat one operation across a long list, such as 20 record lookups or 50 endpoint checks? Does a tool return far more data than Claude needs, so that a filter, aggregate or summary would do? Is it a search or retrieval agent that mostly issues query after query and sifts the results? Each of these patterns is a strong match for programmatic tool calling, the Claude API feature that lets Claude's scripts invoke tools in a code execution container with version `code_execution_20260120` or newer.